`anthropic_beta_workspace`, added in version 0.2.0 of the Anthropic Terraform provider, manages the same workspaces as `anthropic_workspace`. Because the two resource types point at the same objects, each workspace should be managed with only one of them. The page for `anthropic_beta_workspace` explains how to move a workspace over to it.